Finding out why Apple's iPhone, Mac and iPad sales fell in Q3 FY2023, or why Services grew 8.2%, took more than the supplied PDF offered. Claude Haiku 5.5 said so in its extraction and pointed to the full Form 10-Q or earnings release commentary as the material needed. Its input had condensed statements of operations, balance sheets and cash flows, but no MD&A (Management's Discussion and Analysis). This case of the input documents limiting a sub-agent's extraction appears in the Claude Cookbook recipe "Using Haiku as a sub-agent".